**`is_error` on `user.custom_tool_result` (Claude Managed Agents, Python)**

`is_error` flags a custom tool's result as a failure when a Python client reports it to a Claude Managed Agents (beta) session. Set it to True and put the error text in `content` as a text block. The reference tool loop (Python 3.11+, `anthropic` 2.19.0+) does so for any exception the tool raises, which keeps the loop alive. Here `send` delivers the event, and empty output becomes `(no output)`.

```python
await send(
    {
        "type": "user.custom_tool_result",
        "custom_tool_use_id": call.id,
        "content": [{"type": "text", "text": text or "(no output)"}],
        "is_error": is_error,
    }
)
```